The Claude Console can refuse a homepage or redirect URI edit on a Linked billing app without offering any way to verify the new domain. In the Claude Platform OAuth beta, this happens when the app's status is **In review**, and the remedy is to make the move after the review is over. An app still in testing faces the domain check only at publishing. During review, local redirect URIs are exempt, but the homepage and all other redirect URIs have to be on your organization's proven domains.